**Settings › Import and Settings > Import & export in Claude Desktop v2.42304.0**

Two import and export screens changed in Claude Desktop v2.42304.0 (2026-10-15). Settings › Import stopped offering the third-party app's local MCP servers to organizations under the HIPAA restriction. In third-party (3P) deployments, session export in Settings > Import & export switched its default range from the last 30 days to everything, and began listing what the exported file includes and leaves out. Importing a Claude Desktop export file was also changed to start on everything.